**Q: I run several workers against Zoom MCP, and a colleague says I shouldn't keep reusing the same refresh token. Is she right?**

She is. The OAuth setup guide in the partner-built Zoom plugin (Anthropic's knowledge-work-plugins repository) says to treat the Zoom refresh token, the credential you exchange for a new access token, as **single-use**, because every successful refresh can return a new refresh token. Three practices follow:

- Persist the newly returned refresh token atomically with the new access token, so the two are saved together.
- Stop using the old refresh token once a refresh has succeeded.
- Avoid concurrent refresh requests against the same stored token.

The last point applies to your workers: two of them should not refresh the same stored token at the same time.